**Q: We run a live app that answers questions from a handbook stored in the Files API. A new edition is ready. What order should I do things in so requests don't break?**

Files stored in the Claude API's Files API can't be edited, so replacing the handbook takes three steps, in this order:

1. Upload the new handbook and save its new file ID.
2. Switch your requests to the new file ID.
3. Delete the old file.

Deletion comes last for a reason. Once the old file is gone, any request that still sends the old file ID fails with a 404 error, and a deleted file can't be recovered. In the Anthropic Python SDK, step 1 uses `client.files.upload()` and step 3 uses `client.files.delete(file_id)` with the old ID.